Spending on eval runs for a library's Claude-powered book-recommendation assistant is close to the cap that the product owner agreed to. The last rounds each brought real gains, and one evident idea, rewriting the tool descriptions, has not been attempted. The developer's script would simply halt at the limit.

In the `/claude-api hillclimb` loop, the budget guides the work and is not a wall. When the limit approaches while the score is still rising, or while an obvious idea remains untried, the right move is to say so and offer an extension instead of stopping cold. Both conditions hold here, so the developer reports the trend, names the untried rewrite and proposes more rounds. The extension is an offer: how many rounds to run and when to stop remain the owner's call.